An `mcp_oauth` credential stored in a vault is subject to a validation restriction in Claude Managed Agents (beta, header `managed-agents-2026-04-01`). When code in a `limited` cloud sandbox sends a request to validate it, the Claude API answers 400, with a message beginning `Requests sent from a sandbox with restricted network access are not allowed to validate a credential.` The other vault restriction errors, such as those for creating or updating a credential, use 403. The validation call needs to move out of the sandbox.